Half a file could be written to disk if a manual tool loop trusted every input that parsed. When a streamed Claude API response runs out of output tokens during a `tool_use` block, the Anthropic Python SDK turns the truncated input into a valid partial object. The fix is to skip execution and retry with a larger token limit. The signal to check on a response with tool calls is `stop_reason == "max_tokens"`.

```python
tool_uses = [b for b in response.content if b.type == "tool_use"]
if tool_uses and response.stop_reason == "max_tokens":
    # A truncated tool input parses as a valid partial object; don't run it.
    raise RuntimeError("tool input truncated; retry with a higher max_tokens")
```